**Q: Our company is consolidating teams, and saved Claude Opus 5.6 chats from the old organization will resume under the new one. Anything that gets lost?**

The thinking blocks would be. A Claude Opus 5.6 thinking block works only in the account that produced it or in a linked account, and on the Claude API "account" means your organization. Send the conversation through any other account and the API drops those blocks.

You have two routes. One is to record which organization created each stored conversation and always replay it through that one. The other suits your case, since both organizations are your own: ask your account team about linking them so that conversations can move between them.